"Is this another mandatory course to click through?" a laboratory manager asks when she hears that AI instruction is coming. The learning and development specialist who has to design the program wants a better framing than a box to tick.

Anthropic's Enterprise AI Transformation Guide for Life Sciences offers one. It recommends treating training not as compliance modules but as an investment in people's ability to deliver better science with less administrative drag. In the guide, this framing supports a larger aim: scaling a successful pilot depends on deep AI capability in every role, and the training has to build real capability.

The specialist can answer the manager in those terms. The purpose of the program is to help her team do better science and carry less administrative burden, and its content should be planned around those two outcomes.